A developer who keeps personal preferences in their home directory might expect those to stop Claude Code from picking up a repository's `AGENTS.md`, since by default a project-level `CLAUDE.md` does exactly that. They don't. Three kinds of instruction file load together with `AGENTS.md` and are ignored when Claude Code decides whether to read it: the user-level `~/.claude/CLAUDE.md`, the managed `CLAUDE.md` that an organization deploys, and files in `.claude/rules/`. Direct reading of `AGENTS.md` requires v2.1.277 or later.